`Tool` is the Foundation Models protocol that your Swift types conform to in order to act as client-side tools, meaning tools that execute on the device. It needs no changes for Claude. With the beta Claude for Foundation Models package on the OS 27 betas, you hand your tool instances to the session, and Apple's framework runs them whenever Claude calls them.

```swift
let session = LanguageModelSession(model: model, tools: [FindRestaurantsTool()])
```

Here `model` is a `ClaudeLanguageModel`.